# Design note: a PowerShell setup script for Claude Code on Agent Platform

This note explains what a PowerShell script for Claude Code on Google Cloud's Agent Platform (formerly Vertex AI) sets and what it leaves alone.

```powershell
$env:CLAUDE_CODE_USE_VERTEX = "1"
$env:CLOUD_ML_REGION = "global"
$env:ANTHROPIC_VERTEX_PROJECT_ID = "YOUR-PROJECT-ID"

# $env:ANTHROPIC_VERTEX_BASE_URL = "https://aiplatform.googleapis.com/v1"
```

**Core variables.** The three active lines enable the Agent Platform integration, choose the global location, and name the GCP project. The base URL line stays commented out, because it is an optional override for custom endpoints or gateways.

**No prompt caching variable.** Caching is automatic with a 5-minute TTL (time to live), so the script needs no line to activate it. Setting `ENABLE_PROMPT_CACHING_1H` to `1` would extend the TTL to one hour, at the cost of a higher billing rate for those cache writes. Setting `DISABLE_PROMPT_CACHING` to `1` would remove caching. A further option is to choose one TTL for the main conversation and another for the requests that Claude Code makes outside it.

**No tool search variable.** MCP (Model Context Protocol) tool search is the alternative to loading MCP tool definitions upfront, and Claude Code picks between the two by model generation. On Claude Opus 4.5, Sonnet 4.5, Haiku 4.5, and later models, tool search is already the default. On earlier models, the Agent Platform serving stacks reject the required beta header, so definitions load upfront, and `ENABLE_TOOL_SEARCH=true` can't override that.